**Getting concise, sourced reports from a delegated researcher**

Only a subagent's report returns to the coordinator in a Claude Managed Agents (beta) multiagent session, so that report should be short, on topic and traceable. The research worker may search and read freely, but it is asked to stay on the assigned question and attach a URL or file path to each claim. Those requirements are written into the narrow `system` argument that the Python call `client.beta.agents.create` receives for the worker:

```python
system="Answer exactly the question you are given. Search and read as much as you need, then report concise findings with a source URL or file path for every claim."
```